Subtitling a documentary series is one long conversation for a film studio's agent. Its fast model checks in with a stronger one repeatedly, and each check sends that model the growing transcript. The developer wants those repeated reads cached.

The advisor tool has a setting for this. The tool is a Messages API beta (header `advisor-tool-2026-03-01`) in which an executor model consults an advisor model that reads the transcript. Adding `caching` to the tool definition enables prompt caching for the advisor's own transcript across its calls within a conversation:

```json
{
  "type": "advisor_20260301",
  "name": "advisor",
  "model": "claude-opus-5-6",
  "caching": {"type": "ephemeral", "ttl": "1h"}
}
```

The `ttl` accepts two values, so the other valid object is `{"type": "ephemeral", "ttl": "5m"}`. Advisor caching stays off while `caching` is `null`, which is its default when the field is omitted.